Two product managers, Nadia and Joel, both start cloud sessions in Claude Code on the web. Nadia has found a control for fast mode near where she picks the model, but Joel sees nothing like it and asks why.

The Claude Code 2.1.281 changelog added a Fast mode switch to the composer's model menu in Claude Code on the web cloud sessions. It is shown when two conditions hold: the user's plan includes fast mode, and the selected model supports it. Nadia meets both, so the switch appears in her model menu. Joel has two things to check. His plan may not include fast mode, or the model he currently has selected may not support it, and either one would keep the switch from showing.